Inference geo is one half of Claude Platform's data residency feature, and it answers only the question of where the model runs. It applies request by request through the `inference_geo` parameter (Claude 4.6 and later models) or a workspace default. The other half, workspace geo, is independent of it. Sending `inference_geo: "us"` keeps model inference on US-based infrastructure, but it has no say over where data is stored at rest or where endpoint processing takes place. Workspace geo governs those.